**Organization `uuid`**

The `uuid` field returned by the List organizations endpoint of the Claude Compliance API is the canonical identifier for downstream lookups. It is the value that fills the `{org_uuid}` path parameter on per-organization directory endpoints, as in `/v1/compliance/organizations/91012d09-e48b-438e-a489-1bebfd8fa6f9/users`. It also equals the `organization_uuid` field on Activity Feed, chat, project, and session records, so `uuid` and `organization_uuid` can be joined directly.